**Q: Claude API, thinking off plus `max` effort on Claude Opus 5. Allowed?**

No. On Claude Opus 5, a request that turns thinking off can't use `max` effort, and `xhigh` is ruled out too. The Claude API rejects either combination with a 400 `invalid_request_error`. Claude Sonnet 5.5 and Claude Haiku 5.5 follow the same rule: thinking off works only at `high` effort or lower, where effort is the level set in `output_config.effort`.

The value that turns thinking off differs by model. Claude Opus 5 and Claude Haiku 5.5 take `{"type": "disabled"}` for `thinking`, and Claude Sonnet 5.5 takes `{"type": "between_tools"}`. These request fields are valid on Claude Opus 5:

```json
{
  "thinking": {"type": "disabled"},
  "output_config": {"effort": "high"}
}
```